# Annotated trace: one connector sign-up as the authorization server sees it

This trace follows a logged-out person who adds a connector in Claude and signs up with Claude, a Beta Service whose endpoints and parameters can change.

**Entry 1: the browser arrives.** The person clicked **Continue with Claude**, so Claude sent the browser to the authorization endpoint:

```text
https://auth.example.com/authorize?response_type=code&client_id=CLAUDE_CLIENT_ID&...&idp_hint=claude
```

`CLAUDE_CLIENT_ID` is the ID by which this server knows Claude. The developer's OAuth app in the Claude Console has a different client ID, and it isn't the one in this URL.

**Entry 2: the request is stored.** After the usual validation for an authorization request, the server generates a new random value and saves the request and the current time under it in the browser session. Every later page carries the value, which keeps two open tabs from mixing. If the server resets the session at login, it moves the saved request into the new session.

**Entry 3: a branch is chosen.** Three cases are tested in order, and the first match wins. The person isn't logged in to the product, so the jump to the permission screen doesn't apply. (A server may also choose to treat a logged-in person as logged out.) The second case, `idp_hint=claude` present, matches. The third case, neither, is never reached.

**Entry 4: the hint is used.** This server redirects straight to Claude's approval page. It could have shown an optional Continue with Claude page first. It acts on the parameter once for this saved request and no more, which prevents a redirect loop.

**Entry 5: the connection completes.** After sign-in and approval on the permission screen, the saved time is under 30 minutes old. The server redirects to the `redirect_uri` from Claude's request with its own authorization code and Claude's `state`.